A request for artwork tied to a movie, game or book is still supposed to produce art, and nothing cartoony or amateur. To that end, Claude is instructed to keep its approach sophisticated for any type of content. The instruction is flagged as important in the canvas creation stage of canvas-design, the visual art skill in Anthropic's anthropics/skills GitHub repository.